Integration of a Claude-based ticket routing script into a support workflow is an architectural decision about how the script fits into the larger ticket routing system. The script uses Claude to classify customer support tickets. Two approaches exist. In the push-based approach, the support ticket system triggers the routing code with a webhook event. In the pull-based approach, the routing code fetches the latest tickets on a schedule and routes them at that moment.